Moving its billing to AWS Marketplace, a genealogy website repoints its self-run agent workers at the AWS endpoint. The machines are unchanged and still hold the environment key generated in the Console, yet none of them can authenticate.

The key is the problem. On Claude Platform on AWS, which Anthropic operates through AWS infrastructure, Console-generated environment keys don't work against the AWS endpoint, `https://aws-external-anthropic.{region}.api.aws/v1/...`. Self-hosted Managed Agents workers there authenticate with IAM/SigV4 (AWS identities and signed requests) or an AWS-Console API key, plus the `AnthropicSelfHostedEnvironmentAccess` managed policy. The developer drops the old environment key, chooses one of those two credential types and attaches the policy. She should also note a related limit on this platform: sessions on self-hosted environments cannot attach memory stores, and the attempt is rejected at session create.